The live progress pane of the code-modernization plugin is built on function hooks, a Claude Code feature that is in early access and switched off by default. Starting Claude Code with a flag turns them on:

```sh
CLAUDE_CODE_ENABLE_FUNCTION_HOOKS=1 claude
```

If the flag is left out, the pane never loads. The plugin's commands, agents and workflows behave the same way they otherwise would.